A research associate's spreadsheet shows three market figures in billions of dollars: 18.5, 2.3 and a range of 14.9-22.1 drawn from several reports. She needs to decide how they should appear on a slide.

The Pitch Agent plugin's pitch-deck skill, in Anthropic's financial-services repository on GitHub, gives typical rounding conventions for market sizes. At $10bn or more, a figure rounds to the nearest $1bn, so 18.5 becomes $19bn. Under $10bn, it rounds to the nearest $0.5bn or $0.1bn, and the skill's example turns 2.3 into $2.5bn. A size range matches the precision of its sources, so 14.9-22.1 becomes $15-22bn.

The smaller market gets finer steps because the skill's principle is that rounding should not materially change the figure. These conventions are typical ones, adjusted to the magnitude of the values and the template's style.